**If the Claude Platform is offered on Google Cloud, then Google is the one running it, right?**

No, Anthropic operates the platform. According to Anthropic's page for its November 17, 2026 webinar with Google Cloud, "Build Agents with the Claude Platform on Google Cloud," the full Claude Platform is now on Google Cloud under an offering named "Claude Models on Google Cloud (Anthropic managed)." The words in parentheses match the arrangement that the page describes. Google Cloud's part, as the page presents it, concerns the customer's account: a team works from the Google Cloud account it already runs, uses its existing Google Cloud IAM credentials, and is billed on a Google Cloud invoice.